`api.anthropic.com` serves three purposes for Claude Code in a Claude Enterprise organization with the HIPAA configuration. It carries Claude API requests, it carries telemetry, and it is needed for the organization policy that tells Claude Code the HIPAA configuration is on. Administrators allow it through their proxy and firewall over HTTPS on port 443, permitting the whole host instead of individual paths.